Three teams at a software agency arrive with three video requests. One wants clients to join Zoom meetings from within the agency's own app. Another wants a video product designed entirely from scratch. The third wants a tool that lives inside Zoom's own application. The `choose-zoom-approach` skill in the partner-built Zoom plugin, part of Anthropic's knowledge-work-plugins repository, gives Claude a different SDK (software development kit) for each case.

Embedding Zoom meetings into an app maps to the Meeting SDK (`meeting-sdk`), which answers the first team. Building a fully custom video experience maps to the Video SDK (`video-sdk`), the fit for the second. Building inside the Zoom client maps to the Zoom Apps SDK (`zoom-apps-sdk`), which serves the third. The deciding question is what is being built and where: a Zoom meeting in your app, a custom video experience, or something within the Zoom client.